**Two Console admin keys, same org, same prefix. The newer one reaches Safety Cases and the older one doesn't. How come?**

Creation time explains it. A Console Admin API key (prefix `sk-ant-admin01-`) has no scopes to select. It receives its Claude Compliance API scopes when it is created and never gains more.

- It reaches the Activity Feed, with `read:compliance_activities`, if it was created while the Compliance API was on for the organization.
- It reaches Safety Cases and Safety Notices if it was created while the Safety Cases API was available to the organization.

Your older key probably predates that availability. Keep this in mind when rotating: a replacement key created while the Safety Cases API is available also gets the Safety Cases scopes, even if the key it replaces lacked them.